The "Clinical Problem" and "Evidence Gap" paragraphs open the Study Rationale (Section 2.1) in protocols written with the clinical-trial-protocol skill from Anthropic's healthcare plugin. The first describes the disease's epidemiology, prevalence and incidence, the current standard of care, and the limits of current treatments, namely efficacy gaps, safety issues and access problems. The second states what is unknown about treating the condition, the specific question this study answers, and why it has not been adequately studied before. Each paragraph has a 15-line target.